**Hi! I sync a few plugins from claude.ai and use Claude Code cloud sessions. Does my first message have to sit there until all their local MCP servers are up? There's one server I actually do want ready from the start.**

It doesn't have to wait anymore. Claude Code 2.1.304 (October 19, 2026) improved cloud sessions so that the first turn of a new conversation no longer waits for the local (stdio) MCP servers of plugins synced from claude.ai. The exception is a server that sets `alwaysLoad: true`, which the first turn still waits for. For the server you want ready from the start, `alwaysLoad: true` is the setting that keeps the wait in place.